**Iterating on one plugin eval case with fewer runs**

By default a Claude Code plugin eval case takes six runs, three with the plugin and three without it, and each one is a real model call on your account. While refining a single case, you can cut that down to one run of one arm by selecting the case by its directory name under `evals/`:

```bash
claude plugin eval . --case first-case --runs 1 --ablation none
```

Treat the outcome as provisional, since a lone run is noisy. Go back to the default three runs to verify a change before relying on it.